`IDENTITY_ENDPOINT` is the environment variable that holds the managed identity token URL on Azure App Service, Functions and Container Apps. A workload federating with the Claude API requests its Microsoft Entra token there, since the Azure Instance Metadata Service (IMDS) is not reachable on those three platforms. The request is built as follows:

```text
URL:         value of IDENTITY_ENDPOINT
Header:      X-IDENTITY-HEADER set to the value of IDENTITY_HEADER
api-version: 2019-08-01
```